**I'm reading through the prompts for Clinical Trial Forecast and some paths start with data/. Am I right that this prefix gets dropped when the skill runs?**

Yes, you have it right. Paths in the prompts of the Clinical Trial Forecast skill (in the anthropics/life-sciences repository) are relative to the project folder, and the step's brief gives a helper the full path of that folder. A path written `data/...` refers to the same path inside the project folder with the `data/` part left off. This is one of several places where the file layout in a prompt differs from the layout of an actual run.